A home-repair chatbot on the Claude API sends only its most recent turns to limit request size. Its developer has learned that this breaks preserved thinking, where replayed `thinking` blocks verify only if the conversation before them is unchanged. She needs a replacement for the sliding window, reported as `rolling_truncation`.

Without the `compact-2026-09-04` beta, she has three choices:

1. Use server-side compaction or context editing in place of client-side trimming.
2. Use simple compaction: send a summary plus the new turn, with nothing older replayed.
3. Keep the window and give up the thinking on the retained turns.

The third option has two forms with equivalent effect. She can strip that thinking in a deterministic, recorded way, or send `drop_block`, the `prefix_mismatch_behavior` mode that drops failing blocks instead of rejecting the request. She should measure the effect of the choice on her conversations.